# Telling permission problems from network problems in CMEK

A key management service can turn Anthropic away because Anthropic lacks access to the key or because network controls stop the call. For customer-managed encryption keys (CMEK), two different 400 errors reflect this.

## Refused calls

`cmek_key_disabled` carries the message "Customer-managed encryption key is disabled or revoked. Re-enable the key to restore access." The service refused Anthropic's call. Check first whether the key is disabled, then whether Anthropic's access was removed. On Google Cloud KMS, this command checks the grant to Anthropic's service account:

```bash
gcloud kms keys get-iam-policy <your-key-name> \
  --project=<your-project-id> \
  --location=<region> \
  --keyring=<your-keyring-name>
```

On AWS KMS, two more checks follow, in this order: a key policy that lists workspaces but skips this one, and an IP condition that blocks Anthropic's outbound IP addresses. The last cause involves IP addresses, yet it belongs to `cmek_key_disabled`.

## Blocked calls

`cmek_key_network_blocked` means network access controls, such as a KMS firewall or an IP allowlist, blocked the request. The key might be fine. Add Anthropic's published IP addresses to the service's network rules, and contact Anthropic support if those rules already appear correct.

## The same split during Azure verification

On Azure Key Vault, verification can fail on either side. A new role assignment may take a few minutes to apply, so wait and retry. The vault's network rules may block Anthropic, so compare them with the vault settings Anthropic needs. The remaining causes concern the key: its current version needs the organization tag, and an unsupported key type or an AES key shorter than 256 bits calls for creating a key of a supported type and adding that one instead.